A wrong name or address on a Claude Team plan invoice that has already arrived cannot be fixed on that invoice. For Team plans bought directly on the web, issued invoices are final, and Anthropic can neither change them nor send a revised version. What can be corrected is the next invoice and those after it. An owner does that by updating the billing details in Organization settings > Billing.